A release manager at a software vendor checks a Model Context Protocol (MCP) add-on's repository every week, afraid that its behavior will shift between her quarterly releases.

For Stable extensions, SEP-3392 (Extension Lifecycle, Final, created 2026-09-25) gives her known dates. A Stable extension may change only by publishing a new revision together with, or after, a new core protocol revision is released as Current. Every request declares its protocol revision, so a change takes effect without breaking peers still on an earlier revision. She can plan around core revisions and read the extension's `draft/` directory to see what is coming.

The rule matched existing practice: `ext-tasks` snapshotted its schema by core revision, and `ext-skills` pinned its stable specification to `2026-07-28`. Both were classified Beta, however, so they may still make breaking changes. Editorial fixes to Stable revisions are allowed at any time.